Halfway through a tutorial, a developer building a recipe-scaling app hit a wall. The steps said to run `spire-agent api fetch jwt`, and his Kubernetes cluster has no SPIRE at all. He started drafting a ticket to install it, only so that his pods could reach the Claude API with short-lived tokens.

That installation isn't required. Workload Identity Federation (WIF) authenticates workloads to the Claude API with identity tokens from your own identity provider, and SPIFFE JWT-SVIDs, the signed tokens that SPIRE issues, are only one option. A Kubernetes cluster without SPIRE can use WIF by authenticating with the cluster's native projected service-account tokens instead.

He can close the ticket and switch to Anthropic's guide "Use WIF with Kubernetes". The SPIFFE instructions suit places where SPIRE Agent runs, whether Kubernetes pods, virtual machines or bare-metal hosts.